The product manager of a grant-proposal assistant asks for a one-line "now working on" label and, in the same response, a readable account of Claude's reasoning. The developer has to tell her that one request can't deliver both.

In the Claude Messages API, thinking titles (beta) are short status lines streamed while Claude thinks. They take the place of the summary in each thinking block, so a request receives either titles or summaries. The choice depends on what the user should see:

| Goal | Use |
| --- | --- |
| A status line during reasoning | Thinking titles |
| The reasoning itself | A summary of the thinking |
| Only the notes between tool calls | Progress updates |

If the label matters more, the developer streams the request, sets `thinking.display` to `"titles"`, and sends the beta header `thinking-display-titles-2026-12-01`. If applicants need to read how Claude reasoned, the summary is the right pick.